`phase-3-verify/` is phase 3 of the How We Claude Code workshop in Anthropic's anthropics/cwc-workshops repository. It contains a todo app built with Vite and React that demonstrates a verifiable component architecture. The app is separate from the earlier phases: it is not the bill-splitting app that phase 1 specifies and phase 2 designs.